`ANTHROPIC_AUTH_TOKEN` and `ANTHROPIC_API_KEY` are the two environment variables to handle before the `ant` CLI or an Anthropic SDK scripts customer-owned storage on Google Cloud Storage, a part of Enterprise Frontier Safeguards (beta). The first receives the `org:admin` access token, and the second is unset, since the API key is sent whenever both are present.

```bash
export ANTHROPIC_AUTH_TOKEN="your-access-token"
unset ANTHROPIC_API_KEY
```

The token is short-lived. Replace it after a 401 error.